Investment clients who expect deterministic outcomes and cannot afford randomness in their analysis made reliability and consistency the paramount concerns for one Claude customer. That customer was BlueFlame AI, whose CTO, Ed Chu, said the company's own testing had shown Claude to be "consistently reliable." His statement is quoted in Anthropic's BlueFlame case study, which gives no specific model version for those tests.